Exact wording sometimes has to reach a user while an asynchronous agent on Claude Fable 5 still has hours of work ahead. One property of tool use makes this possible: the input to a tool call is never summarized and therefore arrives intact. A developer can build on that by defining a client-side tool whose input is the message itself, displaying that input unchanged in the interface, and replying with a brief acknowledgement so the turn carries on. This tool is called `send_to_user`.